Early stopping, approvals, progress updates and subagents are typical concerns for someone building an agent on Claude Fable 5.2 or Claude Mythos 5.2. So are effort, code ownership, built-up caution, reports and refusals, and the question of what to do with instructions and harnesses written for earlier models. Claude Platform handles every one of these subjects for both models on a single page, "Prompting Claude Fable 5.2".